**Forum Answer: "My `system.message` works sometimes and fails other times" (Claude Managed Agents, Python)**

> My travel agent on Claude Managed Agents uses Claude Opus 4.8. I push updated trip constraints with `system.message`. Usually it is accepted, but it fails whenever the agent has just called my custom fare-lookup tool.

Claude Opus 4.8 supports the event, so the likely culprit is session state. After a custom tool call, the session can go idle with `stop_reason: requires_action` while it waits for your `user.custom_tool_result` event, the one that hands back the tool's output. The same state occurs when a tool call awaits a `user.tool_confirmation`, the event that approves or denies a paused call; that pause happens under `always_ask`, or under `auto` if the server reached no determination.

In that state, a `system.message` sent alone is rejected, and so is one paired with a `user.message`, until the pending tool events are resolved. It is accepted only when it comes after a tool result event within the same request. The `events` list of `client.beta.sessions.events.send` (the Python SDK call for `POST /v1/sessions/{id}/events`, session ID first) can carry both:

```python
client.beta.sessions.events.send(
    session.id,
    events=[
        fare_result_event,  # your user.custom_tool_result event
        {
            "type": "system.message",
            "content": [
                {"type": "text", "text": "Only suggest nonstop flights."},
            ],
        },
    ],
)
```

Order matters: the tool result goes first and the system context trails it. One exception applies to async tools, where a `system.message` may also follow a `user.message` in the same request.